**Q: The TXT record is visible in DNS, and I even deleted and re-added the domain in Claude to reset things. Why is it still Pending?**

The re-add is the likely cause. Each time a domain is removed and added again during Claude single sign-on setup (Team, Enterprise or Claude Console), a new verification value is generated, so a record published earlier stops matching. Update the DNS TXT record with the new value. Then compare the strings closely: the check is case-sensitive, it needs the whole string including the `anthropic-domain-verification-…=` prefix, and one wrong character keeps the domain Pending. If the record is correct and has propagated but the status still doesn't change, contact Support.